An on-call bot investigates server alerts, and its wrapper automatically sends "keep going" whenever the agent falls quiet. After one expensive investigation, that nudge comes back as a 400 listing four event types.

The session reached its budget, the spend cap in Claude Managed Agents, and is `idle` with `stop_reason: budget_reached`. At the cap it accepts only settle events, which resolve work already in progress:

- `user.tool_confirmation`
- `user.tool_result`
- `user.custom_tool_result`
- `user.interrupt`

Anything that starts new work, such as the wrapper's `user.message`, is a 400 naming that list. The wrapper can still deliver an outstanding tool result or confirmation, but no event resumes the session. Only changing the cap or removing the budget does that.

The wrapper should check `stop_reason` before nudging. On `budget_reached` it can change the cap to a value strictly greater than the consumed list cost, or remove the budget, which is permanent.